Developers on a mobile team attach large screenshots and files to their requests, and some of those requests come back from the Claude apps gateway with `413`. Their workaround has been to shrink images by hand before sending them.

The cause is `limits.max_request_bytes` in `gateway.yaml`, which caps the inbound request body. Its default is 32 MiB, and the gateway answers an oversize request with `413` before it buffers the body. The administrator can raise this value for large file or image requests. The gateway reads `gateway.yaml` once, at startup, so the new cap applies after a restart.

The same `limits` block has a separate key for URLs. `limits.max_url_length` is unset by default, and when an administrator sets it, an over-long URL returns `414`. The status code shows which setting is involved: `413` points to the body size and `414` to the URL length.